**Walk me through starting the EFS application. We call the Claude API directly, on Claude Platform.**

On Claude Platform, applying for Enterprise Frontier Safeguards (EFS, in beta) takes three steps in the Verification Portal:

1. Go to https://portal.anthropic.com/programs/efs-application and sign in with your Claude Console account. If you create an account instead, choose **Company or organization**.
2. Select the organization that applies.
3. Click **Start application** and follow the prompts.

You need the Organization Admin role in the applying organization and in each organization already linked to it in the portal, and a sign-in with a work email on your company's domain. An individual account can't apply. Apply once for the whole company, and skip it if your company already applied.